A graduate student named Hana keeps notes on her thesis through an AI assistant. Sometimes she wants to save a point, sometimes to get a written answer drawn from past notes, sometimes a ranked list of matches, and sometimes to look at one particular entry. She asks which operation fits each need.

Vertiso Memory, a memory plugin in the Claude marketplace, exposes what its listing calls a small, composable toolset over MCP, the protocol through which clients connect to its server. Four tools line up with Hana's needs:

- `remember` captures a durable fact.
- `recall` performs hybrid search with synthesized answers.
- `search` performs a ranked hybrid record lookup.
- `get_memory` inspects specific memories.

Both `recall` and `search` are hybrid, but they differ in result: `recall` gives synthesized answers, while `search` is a ranked lookup of records.